Handover notes for a subtitle-generation service mention, in one line, that its Google Cloud project has a data retention exemption with Anthropic. The developer who inherited the service was about to connect that project to the company's Anthropic organization before the weekend.

That line is a reason to wait. Before linking a cloud account in Anthropic's Verification Portal, contact the Anthropic account team if the account already has zero data retention (ZDR) or a data retention exemption. Her project has an exemption, so the message to the account team comes before **Link account**.

A second case has wider reach. A company that offers ZDR to its end customers also contacts the account team first, and it plans how to separate eligible traffic before it links anything, not only the account in question.

These checks belong at the start, since she couldn't unlink the project herself afterward.